**Q: After the model makes a `wait` call, does Anthropic's server block until my job is done?**

It doesn't. In the Claude beta Messages API, the wait tool (`BetaWaitTool20261101`) is what the model calls when it has nothing to do until a running tool call has a result, but the API itself does not wait. The timing is handled by your application, which sends the next request in either of two situations. The first is that a result is ready. The second is that a time limit has passed, either any `timeout_seconds` in the `wait` call's input or your own `max_wait_seconds`. In that next request, you answer the `wait` call with its own `tool_result`.